**Q: Confused: one step of Claude's Google Cloud storage setup asks for my project's number and another for its ID. Which goes where?**

Customer-owned storage setup for Enterprise Frontier Safeguards (beta) uses both values, in different places:

- **Registering with the Admin API:** `provider_config.project_number` takes the project's number as a string, such as `"123456789012"`. Anthropic refuses a project ID in this field.
- **Downloading the Terraform file in the Claude Console:** enter the project's ID.
- **Running `terraform apply`:** pass both, each as its own variable.

For a project whose ID is `acme-claude-storage`, those two variables in the apply command look like this:

```bash
-var "project_id=acme-claude-storage" \
-var "project_number=123456789012" \
```

The full command also takes `organization_id`, `bucket_name` and `region`.